Appended system messages, meaning entries with `role: "system"` added at the end of the conversation, let an app give Claude Opus 5.6 new instructions without touching the original `system` prompt. Because nothing earlier changes, the prefix check on resent thinking blocks still passes, and prompt cache hits are kept. The pattern works only on supported platforms. Claude Opus 4.7, 4.6, 4.5, 4.1, and Claude Sonnet 5 lack support for these messages, so projects on those models adopt the pattern at the moment they switch.